**Detecting a classifier stop in a Messages API stream (Python)**

*My error handler never fires when a safety classifier halts a stream. What should I check?*

Check the stop reason. A streaming refusal closes a Messages API stream normally, with no error event, and the stream ends with `stop_reason` `"refusal"`. That value comes only at the end, possibly after text was displayed. With the Python SDK:

```python
import anthropic

client = anthropic.Anthropic()
messages = [{"role": "user", "content": "How do I prevent buffer overflows in C?"}]

with client.messages.stream(
    model="claude-opus-5-6",
    max_tokens=1024,
    messages=messages,
) as stream:
    for text in stream.text_stream:
        print(text, end="", flush=True)
    response = stream.get_final_message()

if response.stop_reason == "refusal":
    messages.pop()
    print("\n[This response was stopped. Try rephrasing your message.]")
```

The `messages.pop()` call removes the declined turn. While that turn stays in the history, later requests to the same model keep getting refusals.